**Q: Claude Code sometimes wraps up before my condition for "finished" is actually met. Can I automatically tell it to keep going?**

Yes, with a Stop hook. Stop fires when Claude wants to end its turn, and your hook code can refuse. Check your condition in the script, and if it isn't met, exit with code 2. That blocks the stop, and whatever you wrote to standard error is fed back to Claude as context:

```bash
echo "You're not done yet: the required check hasn't passed." >&2
exit 2
```

Use 2 specifically, because exit code 1 does not block. If you also work with sub-agents, there is a matching SubagentStop hook that fires when a sub-agent finishes.